**Q: How long does the Compliance API keep local session transcripts?**

I mean sessions on users' machines, such as Claude Code in the terminal or Cowork in Claude Desktop.

**A:** The period depends on your Claude Enterprise organization's configuration:

* **Default:** transcripts are retained for 6 years.
* **Custom retention:** when the organization has set a finite custom conversation retention period, that period applies.
* **HIPAA readiness enabled:** transcripts are retained for 30 days.

These figures apply to transcripts from the local session endpoints (`/v1/compliance/apps/sessions/local`). Don't carry them over to remote sessions such as Cowork in the cloud, whose transcripts have no default retention period. The endpoints are read-only, so you can't use them to delete a local transcript early.